A student named Tomás has a weekend to finish a class project and no budget. He needs a database running quickly and wants to know whether he can start without paying anything.

The listing for the Aiven plugin in the Claude marketplace answers both of his concerns in one line: "Free tier available, up and running in minutes." According to that listing, Aiven offers a free tier, and its services come up in minutes. The plugin deploys managed PostgreSQL, Kafka, OpenSearch, ClickHouse and other databases, streaming and apps through Aiven, so it covers the database Tomás needs. The free tier and the setup speed are claims made in the plugin's listing. He can add the plugin from its page on claude.com with the "Add to Claude" button.